# Responsibility matrix: who does what around an EFS bucket on Amazon Bedrock

Offering Enterprise Frontier Safeguards (EFS) through Amazon Bedrock involves the platform that serves Claude, its end customer, and the platform's Anthropic account team. EFS stores retained prompts and responses in an S3 bucket with a KMS key, held by either the platform or the end customer. The table assigns the tasks that are easy to drop between teams.

| Task | Owner |
| --- | --- |
| Create the bucket and key in the Region planned for the end customer's Bedrock project | Bucket holder |
| Add S3 event notifications for `review-cases/` and `review-notices/` | Bucket holder |
| Leave Object Lock default retention unset | Bucket holder |
| Keep out any bucket policy that denies uploads with no encryption header | Bucket holder |
| Grant the platform's AWS role access to a customer-held bucket and key | End customer |
| Search the downloaded EFS eligibility list | Platform, with the account team's script |
| Field the question when a customer is absent from the list | Anthropic account team |

The notifications exist so that every Safety Case is seen by the holder, who is also its reviewer.

The two rows about omitted settings need a deliberate check. AWS accepts a bucket that has either setting, yet deliveries to that bucket fail.

The grant from the end customer lets the platform save the bucket on the project. It consists of `s3:GetObject` and `s3:PutObject` on `amazon-bedrock-retention-storage-validation/*` only, plus `kms:GenerateDataKey` and `kms:Decrypt` on the key.

For the eligibility search, the platform identifies the list through the Python SDK's beta method `client.beta.user_profiles.eligibility_lists.list(...)`, where each returned version has `version.id`, `version.file.size_bytes` and `version.file.sha256`.